A process that uses a Linked billing customer's OAuth access token, but might also have `ANTHROPIC_API_KEY` set, risks sending the key and having Anthropic bill the key's owner. Linked billing (Claude Platform OAuth, beta) offers a per-request guard with three parts. Each request names the customer's user profile in the `anthropic-user-profile-id` header, sets `billing_policy` with `bill_to: "user_profile"`, and includes the beta header `user-profiles-billing-2026-10-01`.